# How to Manage an End Customer with User Profiles in the Claude API Beta

A user profile in the Claude API beta represents one of your organization's end customers. These steps follow a profile from registration to removal.

1. **Register the customer.** Send POST `/v1/user_profiles` (Create User Profile). You get back the ID to send on the requests that you make for that customer.

2. **Find or inspect profiles.** GET `/v1/user_profiles` lists the user profiles in your organization, newest first by default. To check the details stored for one profile, send GET `/v1/user_profiles/{user_profile_id}`.

3. **Create a link to the Verification Portal.** Create Action URL (POST `/v1/user_profiles/{user_profile_id}/action_urls`) makes a link that sends the profile's end customer to the Verification Portal. Create Enrollment URL (POST `/v1/user_profiles/{user_profile_id}/enrollment_url`) makes a link that sends the customer to the Verification Portal from Claude Platform on AWS.

4. **Change details.** Send POST `/v1/user_profiles/{user_profile_id}` with the fields to change. The fields that you don't send are left as they are.

5. **Review or adjust Google-managed data controls.** GET `/v1/user_profiles/{user_profile_id}/providers/google/data_controls` returns the profile's encryption keys and storage buckets for Claude on Google Cloud's Agent Platform, along with each region's status. A POST to that same path turns a control on or off, or changes the key or bucket set for a region. Any control or region that you leave out stays as it is.

6. **Remove the profile.** Send DELETE `/v1/user_profiles/{user_profile_id}`, for example when the end customer closes their account.